`com.anthropic.models.beta.sessions.events` is the Anthropic Java SDK package that contains both classes used to return a custom tool result to a Claude Managed Agents session (beta):

```java
import com.anthropic.models.beta.sessions.events.BetaManagedAgentsUserCustomToolResultEventParams;
import com.anthropic.models.beta.sessions.events.EventSendParams;
```

The first class builds the result event from the call's id and the tool's output. The second holds that event for `client.beta().sessions().events().send(...)`. Use them only after checking the call's `evaluated_permission`, since an `ask` is confirmed before the tool runs and a `deny` is neither run nor answered.